**Why are users asked to approve our MCP headers script in Claude Desktop on 3P? I thought managed settings just applied.**

It depends on how the setting arrives. In a `managedMcpServers` entry, `headersHelper` and `headersHelperArgs` are consent-required settings. When a bootstrap server (a server that returns configuration to the app) delivers either value, it applies only after the user approves it. The exception is when machine-scoped device management set that bootstrap server's address. The `trustBootstrapDelivery` key overrides this default.

Your expectation does hold for the other routes: a value set in an MDM profile, the local configuration file or the Enterprise Admin Console needs no approval.